**Annotated request trace: an on-call engineer tries to stop a batch**

Late on a Friday, Ifeoma noticed that a message batch on Claude Models on Google Cloud (Anthropic managed) had been submitted with the wrong prompt. Her only role was `roles/claude.viewer`. She made these calls in order:

```
1  GET    /v1/messages/batches/{message_batch_id}          allowed
2  POST   /v1/messages/batches/{message_batch_id}/cancel   HTTP 403
3  DELETE /v1/messages/batches/{message_batch_id}          HTTP 403
4  POST   /v1/messages/batches                             HTTP 403
```

**Line 1** succeeded through `messageBatches.get`, which every predefined role holds. The same permission authorizes `GET /v1/messages/batches/{message_batch_id}/results`, so reading a batch's results was within her role as well. Files are arranged the same way: `files.get` covers `GET /v1/files/{file_id}` and `GET /v1/files/{file_id}/content`.

**Line 2** failed because canceling needs `messageBatches.cancel`. Every API route requires one Google Cloud IAM permission from the `claude.googleapis.com` service, and Google Cloud returns the 403 when the caller doesn't hold it. Being able to read the batch had no bearing on this route.

**Line 3** was her attempt at a workaround. Deleting is governed by a different permission, `messageBatches.delete`, which Viewer also lacks.

**Line 4** was a corrected batch. Submitting one takes `messageBatches.create`, the third batch permission missing from Viewer.

**Resolution.** `roles/claude.user` and `roles/claude.admin` each include cancel, delete, and create. Ifeoma paged a teammate who held `roles/claude.user`, and he canceled the batch and submitted the corrected one. The team then gave the on-call engineers `roles/claude.user`, since stopping a batch is part of that duty.